**How to fetch every page of vaults with curl (Claude API, beta)**

List Vaults, the beta Claude API endpoint at `GET /v1/vaults`, hands back vaults one page at a time. These steps walk through all of the pages.

1. Request the first page by leaving out the `page` query parameter:

```bash
curl https://api.anthropic.com/v1/vaults \
    -H 'anthropic-version: 2026-10-21' \
    -H 'anthropic-beta: managed-agents-2026-04-01' \
    -H "Authorization: Bearer $ANTHROPIC_API_KEY"
```

2. Collect the vaults from `data`, the array of `BetaManagedAgentsVault` objects for the current page.

3. Read `next_page`, the pagination token in the same response. A null value means that there are no more results and the walk is over.

4. If `next_page` holds a string, send that value as `page` on the next request. Below, the shell variable `NEXT_PAGE` holds the token copied from the previous response:

```bash
curl "https://api.anthropic.com/v1/vaults?page=$NEXT_PAGE" \
    -H 'anthropic-version: 2026-10-21' \
    -H 'anthropic-beta: managed-agents-2026-04-01' \
    -H "Authorization: Bearer $ANTHROPIC_API_KEY"
```

5. Repeat steps 2 to 4 until the token comes back null.

The number of requests depends on `limit`, an optional int32 query parameter that caps the vaults returned per page. Without it, a page holds at most 20 vaults. The highest allowed value is 100, so `limit=100` gives the largest pages that List Vaults offers, and a list of more than 100 vaults always needs the `page` loop above.